**Added host: what it takes from the first host**

An added host is a Docker Compose host that joins an existing Claude Enterprise MCP tunnel. It uses the server certificate and certificate authority (CA) of the first host. The first host is the one that you set up first, and it ran the setup component unless you use your own server certificate. On the added host, don't run setup and don't schedule renewal.